Raj experimented with an API key months ago on his work laptop. Now that IT has configured the machine for the agency, the tool quits before he can log in, saying `Administrator policy requires a Cloud gateway sign-in on this machine`.

On a device set up for Claude for Government (Claude Code is in early access there), this exit before sign-in means that a credential from earlier use is present. It can be `ANTHROPIC_API_KEY` or `ANTHROPIC_AUTH_TOKEN` in the environment, an `apiKeyHelper` entry in the user's Claude Code settings, or a saved Claude Console key.

Raj removes the variable or the `apiKeyHelper` entry, or signs out in a terminal, and then starts Claude Code:

```text
claude auth logout
claude
```

He then signs in at the **Cloud gateway** screen, which shows his agency's gateway address.